# Design Note: Storing Conversation History with Claude Extended Thinking

**Context.** Our chat service calls Claude on Google Cloud's Vertex AI and sends earlier messages back on each new turn. We are enabling extended thinking, the feature that has Claude reason before it answers, and the history store must change to match.

**Decision 1: Store assistant messages as multiple blocks.** Until now, a user message with a text block has produced an assistant message with a text block, and we saved that text. Under extended thinking, the assistant message contains a thinking block with Claude's reasoning process and then a text block with the final response. The store will record each block along with its kind.

**Decision 2: Treat thinking content as read-only.** Thinking blocks are cryptographically signed against tampering. The reason is that Claude depends heavily on this content to generate responses, which makes preventing modification crucial for safe, consistent behavior. No component of ours may rewrite thinking text.

**Decision 3: Support a redacted variant.** When internal safety systems flag Claude's thinking process, the raw text is replaced by a `redacted_thinking` block. Its `data` field holds the real thinking, encrypted. Code that reads assistant messages must recognize this block and must not assume that readable reasoning is always present.

**Decision 4: Keep redacted blocks in the history.** Neither our developers nor our interface can read the encrypted content, so there is no reasoning to display. The block remains useful, because including it in future turns lets Claude retain the context of its earlier reasoning. We will save it and send it back with the rest of the message.